**Q: Can someone just paste a curl command for kicking a service account out of a workspace? I'd like to try it from my terminal before scripting it.**

Here is a call to the Remove Workspace From Service Account endpoint of the Claude API's beta organization API:

```bash
curl https://api.anthropic.com/v1/organizations/service_accounts/$SERVICE_ACCOUNT_ID/workspaces/$WORKSPACE_ID \
    -X DELETE \
    -H 'anthropic-version: 2026-10-21' \
    -H "Authorization: Bearer $ANTHROPIC_API_KEY"
```

Set `$SERVICE_ACCOUNT_ID` and `$WORKSPACE_ID` to the two IDs. Despite its name, `$ANTHROPIC_API_KEY` must hold an OAuth access token with the `org:admin` scope, obtained from `ant auth login --scope org:admin` or a workload identity federation rule. An Admin API key is not accepted. Archived workspaces return 400, and a DELETE against the implicit default-workspace membership returns 200 without removing it.